**Why does Cox's AI lead prefer Anthropic over other model options? Is it about responsible AI, or do the models also hold up when teams compare them?**

Eric Pace, Head of AI at Cox Communications, cited both in Anthropic's June 25, 2026 Q&A. On responsibility, he said a lot of what Cox needs in order to adhere to its responsible AI principles comes out of the box with Anthropic, whereas with other options Cox would have to "go double down on some of that." On performance, he said the results back this up when teams run their own comparisons. He added that he had never seen anybody say, "I was using Claude and I found this other model was better." These are Pace's own observations from his work at Cox.